# How to Set Up and Use the Playground Plugin in Claude Code

These steps cover enabling Anthropic's Playground plugin and working with a playground, the self-contained HTML file that the plugin creates.

**1. Install the plugin.** Add the Playground plugin to your Claude Code configuration. Doing so enables the playground skill.

**2. Know the available templates.** The playground skill comes with four templates for common playground types. Their names are `design-playground`, `data-explorer`, `concept-map`, and `document-critique`.

**3. Ask for a playground.** Request an interactive playground, explorer, or visual tool for your topic.

**4. Find the three parts of the file.** You will see interactive controls on one side and a live preview on the other. At the bottom is the prompt output, together with a copy button.

**5. Adjust the controls and explore.** Change the settings on the control side and look at the live preview to explore the options visually.

**6. Copy the prompt back into Claude.** Once you have finished exploring, use the copy button at the bottom of the playground to take the generated prompt, and bring it back into Claude.

Steps 5 and 6 make up the working pattern of a playground: adjusting controls, exploring visually, and returning the generated prompt to Claude. Because a playground is a single self-contained file, the controls, the preview, and the prompt output are all in that one HTML file.